**Q: Where does Claude for Manufacturing show how it got the hours, and is that kept for later?**

The quote-build skill puts an hours-basis table on the internal cost sheet. Hours come from a ladder whose rungs are current routing, closed-job actuals, the confirmed design and first principles. Per operation, the table lists the rung, path, cutting-data basis, setup and run hours with their range, every other rung with its variance, the variance drivers, and the toolpath check where the CAM path ran. Any `cost_down_proposals` from the geometry estimate sit there, internal only.

An operation record, with fields defined in `reference/hours-ladder.md`, is kept with the quote. It lets a counter re-price without reopening anything and lets the estimate one day be compared with the job's actuals.